# A conversation about content scans and promotion

Two engineers at a Claude Enterprise organization are automating promotion with the Plugins API. Promotion changes the served version, the plugin version that members receive.

**Ines:** My promotion call came back 409 with `scan_pending`. Is the version bad?

**Tomas:** Not as far as that code says. The version's `content_scan` still reads `processing`, so retry once the scan finishes. The bad news is `scan_failed`, a 400. It means the scan blocks the version and it cannot be served. Choosing another version is one way forward.

**Ines:** Could I wait for `claude_plugin_security_scan_completed` on the Compliance API Activity Feed and then promote?

**Tomas:** That has three traps. The event fires when a scan ends with `status: completed`, whatever its `assessment`, so it is no sign of approval. A scan that ends `errored` emits nothing, so you could wait forever. And its `plugin_version` is not a version ID.

**Ines:** I thought feed IDs matched the API.

**Tomas:** Plugin, version, and marketplace IDs in these events do match what the Plugins API returns. `plugin_version` is something else, and no field on a plugin version corresponds to it. Also expect marketplaces that the API never lists, such as one holding plugins that Anthropic publishes.

**Ines:** What will the feed show for a normal release?

**Tomas:** Among other events, `claude_plugin_updated` when the new version is uploaded to the existing plugin, and `claude_plugin_served_version_updated` when the served version changes. If someone deletes the plugin on its own, through the API or in claude.ai, you get `claude_plugin_deleted`.